**Seven EFS roles in two dependent groups**

Five of the seven IAM roles for a customer-held Amazon S3 bucket under Enterprise Frontier Safeguards (EFS) handle retained data: ingest, read, maintenance, media-erasure and verify. The Terraform file builds the remaining pair in a separate resource that depends on that group, so destroying the five takes the pair with them. The pair are the transcripts role, `anthropic-efs-<role_digest>-transcripts`, and the review role, `anthropic-efs-<role_digest>-review`, where `<role_digest>` is a value set in the file. Anthropic's published version is there to be reviewed, and only the **Connect storage** dialog box's file gets run.